**Add marketplace (in-app configuration window)**

**Add marketplace** is a button in the **Plugins** section of the in-app configuration window of Claude Desktop on 3P. It creates an entry for a plugin marketplace, the `marketplace.json` catalog that lists Claude plugins. Clicking it offers four starting points: **Blank**, **GitHub repo**, **Git URL**, and **Marketplace URL**. The form that follows validates the entry and exports the encoded JSON.